Lena built a dashboard that tracks when retiring Model Context Protocol (MCP) features could disappear. She hears that revision names like `2025-06-18` might change to another numbering style and wonders whether her countdown logic would need a rewrite.

Two separate proposals are involved. SEP-1400 proposes replacing date-based revision identifiers with semantic versioning, so it concerns how revisions are numbered. SEP-2596, the feature lifecycle and deprecation policy created 2026-04-17, concerns how features within a revision are retired. It measures the removal window from a revision's release rather than from its identifier, so it applies unchanged whether revisions are dated or semantically versioned.

Lena's dashboard should store each revision's release date and count the twelve-month minimum from there, without parsing a date out of the identifier. Built that way, the countdown holds under either scheme.